**`--metadata` and `--hook-label` for self-hosted runners**

`--metadata key=value` and `--hook-label` were both added for self-hosted runners in Claude Code 2.1.328 on November 19, 2026. The first is an option of `claude --environment` and labels a session for the `spawn-runner` hook. The second is an option of `claude self-hosted-runner orchestrator` and hands chosen session labels to that hook.